Lost contact is the exit case in which a Claude Code self-hosted runner can't reach Anthropic for longer than its lease, for example while its host sleeps. The runner can be removed from the environment, and a removed runner exits when it reconnects. Its log can show a `[runner:fatal]` line containing `runner record gone server-side` or, after a longer outage, `poll auth failed`. The runner doesn't register again by itself, so restart it, unless it is an on-demand runner with a single-use work order. Self-hosted environments are in public beta on Team and Enterprise plans.